Customers of a remote guitar-tutoring service report choppy sound and blurry pictures. The support lead asks for a diagnostics panel in the Windows app, and the developer checks which numbers are available.

The Zoom Video SDK for Windows defines four statistics structures. `ZoomVideoSDKSessionAudioStatisticInfo` holds `frequency`, `latency`, `Jitter`, `packetLossAvg` and `packetLossMax`. `ZoomVideoSDKSessionASVStatisticInfo` holds `frame_width`, `frame_height` and `fps`, plus the same `latency`, `Jitter`, `packetLossAvg` and `packetLossMax`. `Jitter` has a capital J, and the two packet loss fields are `float` while the rest are `int`.

`ZoomVideoSDKVideoStatisticInfo` and `ZoomVideoSDKShareStatisticInfo` each hold four integers: `width`, `height`, `fps` and `bps`. Latency, jitter and packet loss therefore come from the two session structures, and `bps` from the video and share ones. The definitions are in the Windows API reference of the partner-built Zoom plugin in Anthropic's knowledge-work-plugins repository.